**Q: Do I have to clear every one of Claude's findings before I'm allowed to merge? A teammate says open findings always lock the merge button.**

Your teammate is overstating it. You can merge a GitHub pull request while findings from Code Review (the managed service in which Claude reviews pull requests) remain open, unless your repository's own rules block the merge.

The rule to check is in branch protection. If it requires conversation resolution before merging, you need to resolve the thread of each finding before you merge. In that case the restriction comes from the repository's branch protection. Being able to merge also doesn't change what the severity means: a finding marked Important is a bug that should be fixed before merging.